Existing automated rules fail in certain cases, and finding out which ones is useful before handing support tickets to Claude. So is learning how the team sets priorities, what it does with ambiguous tickets and edge cases, whether routing selects a tier of support or a product specialist, and what criteria fix the SLA (service level agreement) or service offering. Each answer about human handling improves how well a developer can work with Claude. This review of the current support approach comes ahead of automation in ticket routing with Claude.